A jewelry brand's creative lead does want cuts in her ad: a different angle for each part, so the earrings are seen from several sides. She needs to know how to get that from Claude.

She has to say so. The QuickDesign CLI skill keeps the camera fixed by default, because documentary-style UGC (creator-style footage such as testimonials or vlogs) reads as one continuous camera point. Claude switches to multi-angle only on an explicit request, such as "alternate angles each segment", "cinematic cut to close-up at the hook", "include an over-shoulder shot of the product" or "studio-style multi-cam UGC". If her wording leaves Claude unsure, it calls `AskUserQuestion`, a tool that presents structured options, with two choices: Fixed camera (recommended for documentary UGC) or Multi-angle (cinematic cuts).